When a Claude Managed Agents session is no longer needed, a Go program can remove it by its ID. This differs from detaching one resource from a session (`Sessions.Resources.Delete`) and from deleting an environment (`Environments.Delete`), because the target is the session itself. The Anthropic Go SDK's beta method for the job is `Sessions.Delete`, paired with the params type `BetaSessionDeleteParams`:

```go
if _, err := client.Beta.Sessions.Delete(ctx, session.ID, anthropic.BetaSessionDeleteParams{}); err != nil {
    panic(err)
}
```